`IllegalStateException` greets the developer of a Java car-dealership lead scorer the moment the upgraded client is built. The service talks to Claude through the dealer group's gateway, which checks a token, and it also has to deliver an API key for the Claude API on the other side. Until now, both went on the builder.

The Java SDK v2 sent `apiKey` and `authToken` in separate headers. The Java SDK v3 (Claude API version `2026-10-21`) accepts at most one credential per builder, so `build()` throws when both are set. To send both values, set the headers yourself:

```java
AnthropicClient client = AnthropicOkHttpClient.builder()
    .putHeader("Authorization", "Bearer " + gatewayToken)
    .putHeader("X-Api-Key", apiKey)
    .build();
```

Have the gateway strip its `Authorization` header before it forwards the request. The Claude API expects one credential for each request, and after stripping only the key remains.